Time series anomaly detection, as laid out in the statistical-analysis skill of Anthropic's Data Analyst plugin, has four steps. First, compute an expected value, using a moving average or the same period last year. Second, compute the deviation from that expected value. Third, flag deviations beyond a threshold, typically 2-3 standard deviations of the residuals. Fourth, distinguish point anomalies, which are single unusual values, from change points, which are sustained shifts.